**Q: I'm new to building agents on the Claude API. Mine usually finishes in two or three tool calls with small results. Should I set up context editing, compaction and subagents now to keep costs low?**

No. Those techniques, along with client-side pruning of old tool results, belong to agent-loop hygiene, whose purpose is to stop long loops from compounding in cost. They are relevant only when your cost profile shows deep loops in which bulky results keep accumulating. A short loop like yours never triggers them, so the extra machinery is pure overhead. Look first at levers such as prompt caching and trimming input tokens, and return to loop hygiene if profiling later shows long sessions filling up with large tool outputs.